**I just want to try an MCP tunnel locally, and I left "Set up programmatic access" off when I created it. Am I stuck?**

Not at all. MCP tunnels on Claude Platform (research preview) have a manual Docker Compose flow, meant for tunnels where **Set up programmatic access** wasn't turned on and for local development and testing.

Its compose file has no `setup` service, the container that otherwise provisions credentials through Workload Identity Federation. You do that work by hand, starting from a tunnel created in the Claude Console:

1. Copy the tunnel domain and token from the Console.
2. Generate a CA and a server certificate with `openssl` (1.1.1 or later).
3. Register the CA certificate in the Console.

After that, write the proxy config and compose file, then run `docker compose up -d`.